An IT director at a freight company has three aging systems with three different futures. One only needs a newer release of its framework, one should be rewritten in a different technology, and one needs a new design altogether. He wonders whether each calls for a separate tool.

According to its README, Anthropic's Code Modernization plugin for Claude Code works with any language and any kind of move. The README names three moves: a newer version of the same technology, a rewrite in another technology, and a rebuild on a new architecture. These correspond to the director's three systems. The plugin's build step offers `uplift` for the version move, `transform` for the new technology and `reimagine` for the new architecture. The breadth of language support is the README's own claim.